**The `schedule` field of a Managed Agents deployment**

`schedule` holds the optional schedule of a Managed Agents deployment (Claude API, beta). In the example response of Unpause Deployment, it has the type `"cron"`, an `expression` and a `timezone`, and it also reports `last_run_at` and an array named `upcoming_runs_at`. The deployment shown produces a report every weekday morning:

```json
"schedule": {
  "expression": "0 9 * * 1-5",
  "timezone": "America/Los_Angeles",
  "type": "cron",
  "last_run_at": "2026-03-16T16:00:09Z",
  "upcoming_runs_at": [
    "2026-03-17T16:00:00Z",
    "2026-03-18T16:00:00Z"
  ]
}
```